**`ANTHROPIC_API_KEY` and `DEPLOY_KEY`**

`ANTHROPIC_API_KEY` and `DEPLOY_KEY` are the two secrets required to release the Claude Agent SDK for Python. `ANTHROPIC_API_KEY` is used for changelog generation and for e2e (end-to-end) tests. `DEPLOY_KEY` is an SSH key used for direct pushes to `main`. Neither one is a PyPI credential: publishing to PyPI needs no secret, because it uses PyPI trusted publishing.